**Q: What keeps a flood of new errors from running up my bill in the Sentry autofix quickstart?**

Two settings in the anthropics/claude-quickstarts project work together. `AUTOFIX_MAX_USD` is a hard spend cap on each Claude Managed Agents session, with a default of $10 at list prices. A session that hits the cap pauses.

Since the quickstart starts one session per Sentry issue, a per-session cap alone could be multiplied by many issues arriving together. `AUTOFIX_MAX_ACTIVE`, which defaults to 3, limits how many fixes run at the same time. A burst of new issues past that limit is logged and skipped instead of multiplying the cap.